**Q: In Anthropic's Data Analyst plugin, how do I choose between asking a question, getting a feel for a table, and just getting SQL written? The commands blur together for me.**

The Data Analyst plugin (anthropics/knowledge-work-plugins) has a separate slash command for each of those needs.

Use `/analyze` when you have a data question. It handles everything from quick lookups to full analyses. Use `/explore-data` when you want to profile and explore a dataset to understand its shape, quality and patterns. Use `/write-query` when you want optimized SQL for your dialect, written with best practices.

The README's example for `/write-query` asks for a cohort retention analysis and adds "We use Snowflake." Claude then writes optimized Snowflake SQL with CTEs, adds comments explaining each step and includes performance notes about partition pruning.